Ferry passengers rarely say how many seats they want, so a timetable assistant's developer gives the seat count a fallback value. The schema derived from the `FindSailing` class now contains `default`, and the Java request builder refuses the class.

That refusal reflects the Anthropic Java SDK's local check on tool schemas, which runs inside `addTool()` on the beta `MessageCreateParams` builder. The check is close to the subset of JSON Schema that the Claude API supports, but the two differ. The SDK's version rejects `default`, and it rejects `pattern` as well.

A second argument moves the decision to the API:

```java
createParamsBuilder.addTool(FindSailing.class, JsonSchemaLocalValidation.NO);
```

`JsonSchemaLocalValidation.NO` applies only to the tool in that call. Other classes added without it keep the default local check, and `FindSailing` still has to satisfy the API's own rules.